Has the model finished learning, or did it stop too soon? A postdoc in a neuroscience lab asks this when her single-cell model ends its run and the results still look unsettled.

For training that doesn't converge, the scvi-tools troubleshooting guide in Anthropic's Bio-Research plugin (anthropics/knowledge-work-plugins on GitHub) names three causes: insufficient epochs, poor hyperparameters, or data issues. Its first suggestion is to train longer, with `max_epochs=400`. Its second is to check the training curves. The trained model keeps a `history`, and the guide plots the ELBO values recorded there for the training data (`elbo_train`) and the validation data (`elbo_validation`) on one chart, with epochs on the horizontal axis, so she can compare the two lines.

```python
model.train(max_epochs=400)

import matplotlib.pyplot as plt
plt.plot(model.history['elbo_train'])
plt.plot(model.history['elbo_validation'])
plt.xlabel('Epoch')
plt.ylabel('ELBO')
plt.legend(['Train', 'Validation'])
```